Every request that reaches Claude by way of Microsoft Foundry tells Anthropic something about the Azure account behind it. Microsoft supplies this information call by call, whether the deployment is Hosted on Anthropic or Hosted on Azure. Among the values Anthropic receives are the Foundry resource the request was sent to, the subscription, and the tenant. These values are the call's account identifiers.